**Can a Claude Tag credential point at any host, including an Anthropic one?**

No. Certain hosts are off limits to every credential, and Anthropic's own hosts are an example. If one appears in the credential's `allowed_hosts` or in `auth.token_endpoint`, the Claude Tag API (beta, for Claude Enterprise organizations only) responds with status `400` and the error code `credential_host_not_allowed`. The message starts with the field at fault:

```text
{allowed_hosts or auth.token_endpoint}: includes a host that no credential may reach
```

The fix is to remove that host from the request. A similarly named code, `credential_host_restricted`, has a different cause: a domain entry in one of your organization's Bundles blocks the host.